**The Document Skills plugin: an overview**

Document Skills is a plugin listed in the Claude plugin marketplace on claude.com. Its listing gives it the developer tier "Verified." The marketplace explains that tier in one sentence: "Verified plugins come from developers whose identity Anthropic has verified." The label therefore concerns who the developer is.

The plugin bundles skills. In the listing, each skill appears as a name followed by a description of what it does and, in most cases, when it should be used. Under "What's included," the listing names these six:

- academy-guide
- algorithmic-art
- brand-guidelines
- canvas-design
- claude-api
- discernment-nudge

Two of these illustrate how the descriptions pair a function with a condition for use.

The canvas-design skill is described as creating visual art in .png and .pdf documents "using design philosophy." Its condition is a type of request: it should be used when the user asks to create a poster, a piece of art, a design or another static piece.

The brand-guidelines skill has a different job. According to its description, it applies Anthropic's official brand colors and typography. It is not tied to one output format; the description extends it to "any sort of artifact that may benefit from having Anthropic's look-and-feel." The brand that it carries is Anthropic's own.

Read together, the two descriptions define their scope in different ways. The canvas-design description names file types and kinds of pieces, while the brand-guidelines description names a visual identity and leaves the kind of artifact open.